**Q: Can the Claude usage in Runlayer go on our Anthropic bill instead of coming through Runlayer?**

It can, through Runlayer's linked billing, which is currently in beta. The condition is that Anthropic bills the customer's Claude Platform organization directly. A customer in that position can link the organization in Runlayer, and from then on Anthropic bills the customer for the Claude usage that happens in Runlayer. Linked billing covers that Claude usage; a subscription that Runlayer charges is still billed separately. Runlayer is an AI security and enablement platform powered by Claude and listed in the Claude Marketplace.